Omar administers his team's Claude API usage and is estimating traffic for a new document assistant. His spreadsheet assumes one request per user question, yet the test logs show several.

A design based on the Claude Cookbook notebook "Multi-document agents" (March 2, 2024) explains the gap. In that Python notebook, which uses LlamaIndex with Claude Opus 5.5 (`claude-opus-5-5`), a top-level query engine picks a per-city `ReActAgent`, and that agent calls a tool. A single `query_engine.query()` call triggers several Claude API requests:

```python
response = query_engine.query("Who and when was Houston founded?")
```

Each sample query used just one tool call and still logged this line four times:

```text
HTTP Request: POST https://api.anthropic.com/v1/messages "HTTP/1.1 200 OK"
```

The lines appeared before the agent's first thought, before the tool result, before the final answer and after it. The notebook sets the root logger to `logging.INFO` with output to `sys.stdout`. Omar can count these lines in his own tests and correct his estimate.